`'claude-opus-5-5' does not support tool types: computer_20251124.` is the 400 that Claude Opus 5.5 returns on the Claude API when `tools` holds an entry of type `computer_20251124`. The message continues with `Did you mean one of` and the tool types that the model accepts. Replace the entry with `computer_toolset_20260801`, which takes no `name`, no display size and no beta header:

```json
{
  "model": "claude-opus-5-5",
  "tools": [{"type": "computer_toolset_20260801"}]
}
```